**The advisor tool as a per-conversation setting**

The advisor tool (Claude API beta `advisor-tool-2026-03-01`), which lets the request's model consult a second model, is best fixed for the life of a conversation. Its `caching` option is set once, and a different advisor, or none, is introduced only in a new conversation. The reason is that editing the tool midway invalidates the thinking blocks already in the history. Where the history-editing check is enforced, as on Claude Fable 5.2 for every account, the edit returns a 400 unless `thinking.block_binding.prefix_mismatch_behavior` is `"drop_block"` (beta `thinking-binding-controls-2026-08-01`) from then on.